**Worked example: creating a meeting for one customer with `ZoomAPIClient`**

A multi-tenant Zoom Marketplace app serves many customer accounts, each with its own stored OAuth tokens. The Marketplace Publishing & ISV Guide in the partner-built Zoom plugin (anthropics/knowledge-work-plugins) makes per-customer calls through this class:

```javascript
class ZoomAPIClient {
  constructor(accountId) {
    this.accountId = accountId;
  }
  
  async request(method, endpoint, data = null) {
    const token = await getValidToken(this.accountId);
    
    const response = await axios({
      method,
      url: `https://api.zoom.us/v2${endpoint}`,
      headers: {
        'Authorization': `Bearer ${token}`,
        'Content-Type': 'application/json'
      },
      data
    });
    
    return response.data;
  }
  
  async createMeeting(userId, meetingData) {
    return this.request('POST', `/users/${userId}/meetings`, meetingData);
  }
  
  async getUsers() {
    return this.request('GET', '/users');
  }
}

const client = new ZoomAPIClient('customer_account_id');
const meeting = await client.createMeeting('me', { topic: 'Team Sync' });
```

Follow the last two lines. The constructor records the account ID. `createMeeting` receives `me` as the user ID, so the endpoint becomes `/users/me/meetings` and the method is POST.

Before anything is sent, `request` asks `getValidToken` for that account's token. The helper loads the customer's stored installation, and three outcomes are possible:

1. No installation exists, and it throws "Account not installed".
2. The stored expiry, `token_expires_at`, has not passed, and the stored access token comes back.
3. The expiry is in the past. The helper refreshes with the stored refresh token, saves the new access token, new refresh token and new expiry, and returns the new access token.

With a token in hand, the call goes to `https://api.zoom.us/v2/users/me/meetings`, carrying an `Authorization: Bearer` header and `Content-Type: application/json`. Listing users with `getUsers()` takes the same route through `request`, using `GET /users`, so it gets the same token check.